How does an agent in Claude Managed Agents find out that saved notes from earlier sessions are available, and how does it open them? A system-prompt note alerts it to a mount, and its ordinary file tools handle both reading and writing. This works because the notes are exposed as a directory on the container's filesystem. What is mounted at that directory is a memory store, the public beta feature for text documents that persist across sessions, attached by way of `resources[]`.